A backend engineer named Tomasz builds order-processing services in Java for an online furniture retailer. His team has decided to use Claude Platform on AWS, and he had started sketching his own wrapper class to talk to it before checking whether Anthropic already shipped something for the job.

Anthropic does ship one. The Anthropic Java SDK, kept in the anthropics/anthropic-sdk-java repository, includes a module named anthropic-java-aws. Version 0.3.0 of that module, released on 2026-05-11, added an AWS client for Claude Platform on AWS. Since the client arrived in that release, Tomasz should check which anthropic-java-aws version his build declares. If it still says 0.2.0, the release dated 2026-04-09, it predates the client, and moving to 0.3.0 gives him the provided AWS client to evaluate before he writes any more of his wrapper.